A value such as `wrkspc_01AbCdEfGhJkLmNpQrStUvWx` is a workspace ID, and it identifies the workspace that a Claude API request runs in. Requests made with a Developer API key scoped to the organization must include one. Adopting a client SDK does not remove that duty, since the SDK's automatic headers cover authentication, `anthropic-version` and `content-type`. The developer supplies the ID in the `anthropic-workspace-id` header:

```
anthropic-workspace-id: wrkspc_01AbCdEfGhJkLmNpQrStUvWx
```